**Decision Guide: Sandboxes for Heavy or Long-Running Agent Work**

In Claude Managed Agents, a sandbox is where an agent executes its tools. Self-hosted sandboxes, released by Anthropic in public beta on May 19, 2026, put compute decisions with the customer, who sets both the resource sizing and the runtime image. This lets agents running long builds, image generation or similar compute-heavy jobs receive the CPU, memory and capacity they need. The following situations help narrow the choice of environment.

**The team already has a preferred sandbox client.** It can bring that client, since any sandbox client is allowed.

**The team wants someone else to handle compute and isolation.** Cloudflare, Daytona, Modal and Vercel are the supported managed providers, and they take on that work.

**The agent will work for hours or needs its state kept.** Daytona's sandboxes are stateful, long-running, full composable computers, and one primitive covers both short bursts and sessions lasting hours. A Daytona sandbox can be paused and later restored with full state intact.

**Someone needs to get into the sandbox mid-session.** A Daytona sandbox remains reachable by SSH or through an authenticated preview URL while the session runs.

**The work needs GPUs or very many sandboxes at once.** Modal is a cloud platform built for AI workloads. According to Anthropic's announcement, its custom container runtime supplies CPU and GPU resources on demand, starts any image in under a second and scales to hundreds of thousands of concurrent sandboxes.

**The team wants sandboxes alongside other cloud building blocks.** Modal's sandboxes rest on the same foundation as its functions, storage and networking primitives.